**Results from the wrong linked organization**

Plugin or connector data that belongs to an unexpected Claude Enterprise organization can be the default at work. Even a Compliance Access Key covering the whole parent organization reads a single organization per Plugins API or Connectors API call, and unless told otherwise it picks the linked organization where it was created. (The Connectors API is in beta and unavailable with HIPAA readiness enabled.) To aim a call at a different linked organization, send its UUID or its `org_`-prefixed ID in the `organization_id` query parameter.